A market-research product splits each report among several agents in one session. Its progress panel asked for live text and stays blank while a report is clearly being worked on.

With Claude Managed Agents (beta), a connection receives previews (`event_start` and `event_delta` events) only for the thread it reads. If the turn ran elsewhere, this stream has nothing to preview. To find which thread ran, list the session's threads with `GET /v1/sessions/{session_id}/threads`. The Python SDK equivalent is:

```python
for thread in client.beta.sessions.threads.list(session.id):
    print(thread.id, thread.parent_thread_id)
```

The primary thread has a null `parent_thread_id`, and child threads have a non-null one. The session-level stream previews only the primary thread. For a subagent's text, open `GET /v1/sessions/{session_id}/threads/{thread_id}/stream` with the `event_deltas[]` parameter. A connection opened after a model request started gets no deltas for that in-flight event.